Of the four scopes that `claude plugin update` accepts in Claude Code, three are the ordinary `--scope` values shared by the plugin subcommands: `user`, `project`, and `local`. The fourth can be the target of an update and never the target of an install. That exception is `managed`, and you select it by passing `--scope managed` to the update command, as shown here for a plugin named `formatter`:

```bash
claude plugin update formatter --scope managed
```